**Fallback credit error: has expired**

```text
fallback_credit_token: has expired; retry without it
```

The Claude API returns this 400 `invalid_request_error` in the fallback credit beta (`fallback-credit-2026-07-01`) when more than 5 minutes have passed. The token, which a refusal supplies so that a retry on a fallback model can be credited for cached input, is no longer valid. Send the retry again with the token left out.